Organizations that want control over connectors, skills, remote compute and package mirrors in Anthropic's science product get it on the Enterprise plan, together with the Compliance API, usage analytics, custom roles, SCIM provisioning and single sign-on (SSO). The product is Claude Science. Anthropic's advice to admins is to read through the documentation ahead of a rollout, given that it is still a beta.